# Questions and answers: good practice for a Rust MCP client

These answers apply to the Rust chatbot client in the Model Context Protocol (MCP) "Build an MCP client" tutorial, which relays tool calls between Claude and an MCP server.

**A server rejects a tool call. Should the client drop it?**
No. Return it to Claude as a `tool_result` with `is_error` set, so that no `tool_use` request is left unanswered.

**Should one bad query end the program?**
It should not. Report the error and let the interactive session continue. Adding context at the process, MCP and model API boundaries is also recommended.

**Can assistant blocks be trimmed or rewritten before they are resent?**
Send them back just as they came, with thinking blocks and their signatures intact.

**Is it enough to send the tool list once?**
Include it in every request, which allows Claude to go on calling tools in later turns. Pair this with a cap on tool turns per query.

**What has to happen at shutdown?**
The MCP session must always be cancelled during cleanup, and cleanup has to run even if connecting or the chat loop failed.

**May the client launch another server mid-session?**
Avoid starting a second server while a session is still active.

**Where do API keys go?**
Keep them securely in `.env` or in the environment.

**How far should a server be trusted?**
Connect only to servers and executable commands that you trust, and validate structured tool results against the output schemas that the tools declare.